**When Claude asks a connector for a new token**

Refresh requests from Claude can arrive while a token is still valid, because Claude refreshes proactively up to five minutes ahead of the stored expiry. They also arrive after a `401` response, which prompts Claude to refresh reactively. Both kinds go to the same place that handled the first authorization code exchange when the user connected to the remote MCP server: the connector's OAuth token endpoint.